A hobbyist who runs a small home server wants an AI tool that can run shell commands, deal with running programs, and work with files, and she would like one add-on that covers all three jobs. Browsing the Claude plugin marketplace on claude.com, she finds Desktop Commander.

Desktop Commander is a plugin listed in that marketplace. Its listing describes it as an "MCP server for terminal commands, process management, and file operations." MCP stands for Model Context Protocol. The three areas in the description line up with her list: terminal commands for the shell, process management for running programs, and file operations for the files.

The listing is at https://claude.com/marketplace/plugins/desktop-commander. The page has an "Install in" entry for installation and a "View source" link to the plugin source, which she can open before deciding.